**Get Per-User Token Usage (Claude API, legacy)**

Get Per-User Token Usage is a Claude API endpoint that reports how many tokens each user in an organization consumed over a date range, ranked by a chosen token metric.

```
GET https://api.anthropic.com/v1/organizations/analytics/user_usage_report
```

It is one of the legacy Claude Enterprise usage and cost reports, available to organizations on a Claude Enterprise plan through an API key with the `read:analytics` scope. Usage that has no user account, such as Code Review usage, is left out. New integrations should use `GET /v1/organizations/analytics/usage` in the Usage and Cost Analytics API instead.